**Q: I'd like to text Claude Code from my phone's Messages app. Do I have to register a bot somewhere, like with Telegram?**

No. The iMessage channel for Claude Code needs no bot token and no external service. A channel is an MCP server, installed as a plugin, that pushes events into the Claude Code session you already have open. The iMessage one reads your Messages database directly to pick up incoming texts and sends Claude's replies through AppleScript. It requires macOS.

Like the other supported channel plugins, it also requires Bun. Channels are in research preview. They need Anthropic authentication through claude.ai or a Console API key, they aren't available on Amazon Bedrock, Google Cloud's Agent Platform, or Microsoft Foundry, and Team and Enterprise organizations must explicitly enable them.